**In the Claude Cookbook fact-check workflow, I assumed a "confirmed" verdict was final once the verifier quoted its evidence. Is it?**

No, a confirmation still has to survive a skeptic. The example is a Claude Code dynamic workflow, a script Claude writes to orchestrate subagents, run from the Python Agent SDK. After the verifier agents finish, every "confirmed" verdict gets its own skeptic agent. That agent re-reads the cited document and tries to refute the confirmation. If the citation does not actually support the claim, the verdict changes to "contradicted". The prompt defines the stage this way:

```text
3. SKEPTIC: for every "confirmed" verdict, one skeptic agent re-reads the cited
source and tries to refute the confirmation. If the skeptic finds the citation
does not actually support the claim, the verdict changes to "contradicted".
```

Only confirmed verdicts are routed to skeptics.